**Is Ultracode the effort level above max in Claude Code?**

*A coworker mentioned Ultracode. I figured it's the highest effort tier. Do I choose it instead of max?*

Ultracode isn't an effort level, so it doesn't sit above max or replace it. It is a separate Claude Code setting. For substantive tasks, it has Claude orchestrate dynamic workflows, fanning the work out to multiple agents. Effort is a different control, which tells the model how many resources to spend on a task. Ultracode works at whichever effort level the session is running at, so you don't have to be on max, or on any particular level, for it to function.